A chat command for team leads at a meal-kit company will let them add, move and remove people in the Claude Console organization. The developer needs to know which calls require the stronger credential.

The Admin API classes requests that change who has access as sensitive actions, sent by default with an access token that has the `org:admin` scope. Each path follows `https://api.anthropic.com/v1/organizations`:

```text
POST   /invites
POST   /users/{user_id}
DELETE /users/{user_id}
POST   /workspaces/{workspace_id}/members
POST   /workspaces/{workspace_id}/members/{user_id}
DELETE /workspaces/{workspace_id}/members/{user_id}
POST   /api_keys/{api_key_id}/enable
POST   /api_keys/{api_key_id}   with "status": "active"
```

In order, they invite someone, change a member's role, remove a member, add a workspace member, change a workspace member's role and remove a workspace member. The last two both enable an API key. An API key can send these only if an admin turns on the exception for API keys.